`memories.create` writes a memory, one text file addressed by `path`, into a Claude Managed Agents memory store (public beta, persistent across sessions). Calling it before any session runs is optional and gives the agent reference material from the start. In the Python SDK the store ID is the first positional argument:

```python
client.beta.memory_stores.memories.create(
    store.id,
    path="/formatting_standards.md",
    content="All reports use GAAP formatting. Dates are ISO-8601...",
)
```

An occupied `path` returns a `409`. Credentials, API keys and tokens must never be stored in a memory.